**Q: `blockMs: 1000` for a tidy one-second poll on `WorkPoller`. Fine?**

No, 1000 is one over the limit. On the work poller for self-hosted Claude Managed Agents environments (beta), `blockMs` sets how many milliseconds a single poll waits for work before returning, and the value must be between 1 and 999. The default is already 999, so leaving the option out gives you the longest wait available. The short ceiling doesn't end your polling, because the helper polls again automatically.

If you want the opposite, a check that doesn't block at all, pass `null` in TypeScript. Python names the option `block_ms` and takes `None` for a non-blocking check, and Go names it `BlockMs` and takes `param.Null[int64]()`.